A person running a second round of rule review in the code-modernization plugin for Claude Code is not asked again about rules they have already decided. Earlier decisions are stored in `RULE_REVIEWS.json`; those rules are left out, and the number left out is reported. The remaining rules come from cards headed `### RULE-NNN`, each giving a Priority and a Confidence, and sometimes a suspected defect or an SME question (one for a subject-matter expert). The cards are in `BUSINESS_RULES.md`, and the command that applies this skipping is `modernize-review`.